In a pull-request assistant for a mobile banking app's codebase, the developer wrote delegation as one function: it launches a helper agent, runs it to the end, and hands back the answer. Logs show that the main agent, Claude Fable 5.1, does nothing for as long as that function runs.

The function is holding up the lead agent, the model that assigns the work. For non-blocking delegation with Claude Fable 5.1, the tool that starts a subagent (the helper) should return immediately instead of keeping the lead until the subagent finishes. The answer travels separately: the harness passes it to the lead in a later `user` message once it's ready, and a different tool lets the lead wait for it. On coding tasks, freeing the lead like this lowers average time to completion at similar quality, token usage, and cost.